**Q: Can we finally delete all our curl scripts for Claude org administration and do it in Java?**

Many of them, but not all. On August 26, 2026, the Admin API arrived under `client.beta.organization` in the Java SDK, along with the Python, TypeScript, C#, Go, PHP, and Ruby SDKs, and it also became available in the `ant` CLI. Some endpoints were left out and remained curl-only at that release: usage and cost reports, the Claude Enterprise user-management endpoints, and the Claude Enterprise analytics endpoints. Scripts that touch those should stay as they are. Scripts for areas such as members, invites, workspaces, and API keys can move to the SDK.